`user.define_outcome` is the event that initiates an outcome in a Claude Managed Agents (beta) session. An outcome states the desired end result and supplies a rubric for a grader to evaluate it against. This example refers to an uploaded rubric file:

```json
{
  "type": "user.define_outcome",
  "description": "Build a DCF model for Costco in .xlsx",
  "rubric": { "type": "file", "file_id": "file_01..." },
  "max_iterations": 5
}
```

On receipt the event is echoed back, now including a `processed_at` timestamp and an `outcome_id`.